**Reading the `dream` resource field by field**

The JSON below is what the Claude API returns when you create a dream, the Claude Managed Agents job (in research preview) that rebuilds an agent's memory store from the store itself and past session transcripts.

```json
{
  "type": "dream",
  "id": "drm_01AbCDefGhIjKlMnOpQrStUv",
  "status": "pending",
  "inputs": [
    { "type": "memory_store", "memory_store_id": "memstore_01Hx..." },
    { "type": "sessions", "session_ids": ["sesn_01...", "sesn_02..."] }
  ],
  "outputs": [],
  "model": { "id": "claude-opus-5-6" },
  "instructions": "Focus on coding-style preferences; ignore one-off debugging notes.",
  "session_id": null,
  "created_at": "2026-04-29T17:04:10Z",
  "ended_at": null,
  "archived_at": null,
  "usage": {
    "input_tokens": 0,
    "output_tokens": 0,
    "cache_read_input_tokens": 0,
    "cache_creation_input_tokens": 0
  },
  "error": null
}
```

**`status`** is `pending` because a dream is asynchronous: the request returns the resource while the work is still ahead.

**`inputs`** has two entries. The `memory_store` entry names the pre-existing store that Claude verifies, deduplicates and reorganizes. The `sessions` entry lists between 1 and 100 sessions, whose transcripts Claude mines for patterns and insights to fold into the result.

**`outputs`** (`Outputs` in the C# and Go SDKs) starts empty. The ID of the output memory store arrives there shortly after the dream begins `running`, once the workflow has cloned the input store. For a brief period, then, a `running` dream can still show `[]`.

**`model`** comes back as an object with an `id` key, here `claude-opus-5-6`.

**`session_id`, `ended_at`, `archived_at` and `error`** are all null at creation, while `created_at` already holds a timestamp.

**`usage`** carries four token counters for input, output, cache reads and cache creation, and each begins at 0.